The lawyers on a deal want a proper Excel workbook with hover notes and dropdowns, but their analyst finds only plain comma-separated files in the agent's output folder.

That is by design in the `diligence-grid` cookbook in anthropics/claude-for-legal, which ships CSVs only. Shipping xlsx from the headless agent would require a trusted runtime and a macro surface that the cookbook deliberately does not assume.

The deploying team does the conversion to `.xlsx` on its own Excel surface, using Claude in Excel, openpyxl, or Google Sheets via the Sheets API. The workbook structure to follow is in `corporate-legal/skills/tabular-review/references/excel-output.md`. It calls for hidden `_source` columns, cell comments that show the quote on hover, state-based fills, a `Verified` dropdown per column, and `_schema` and `_summary` sheets. The analyst builds that transform as a step after the agent finishes.